# Keeping Code Mode off for users

Administrators of Claude Desktop on third-party (3P) may want Code sessions to stay out of Code Mode, the experimental Claude Code feature where Claude calls its tools through scripts it writes. The available control doesn't necessarily end Code Mode in a session already using it on an SSH host, which can continue that way until the user archives or deletes it. With that limit in mind, the way to keep the feature off is to add the name `REPL` to `disabledBuiltinTools`.